Structured outputs, the Claude feature that constrains output to a JSON schema, has stable status on every platform in this list:

- Claude API
- Amazon Bedrock
- Amazon Bedrock (bedrock-runtime)
- Claude Platform on AWS
- Claude Models on Google Cloud (Anthropic managed)
- Claude Models on Google Cloud (Google managed)
- Microsoft Foundry